On Friday afternoon, a QA engineer named Wei asked Claude Code to start a long integration test run in the background of a cloud session, then stopped interacting with it. The session went inactive and stopped while the tests were still going. On Monday, Wei reopens it expecting the run to have carried on. The whole conversation is there, and the test run is not.

This is how a cloud session behaves. It runs in a cloud VM and survives a closed laptop, but it stops after a period of inactivity, and the VM is then reclaimed. Reopening brings back the conversation history only. Background work that was still running when the session stopped is gone.

To get results, Wei needs to ask Claude to start the tests again in the reopened session.